# Design note: making verification structural with a Claude Code dynamic workflow

**Problem.** A draft holds many claims, and each must be traced to a document. One agent doing all of them piles every document into a single context window and begins skimming. Adding "double-check your findings" to its prompt offers no guarantee, since an instruction can be skipped when context is under pressure.

**Approach.** Use a dynamic workflow, in which Claude writes a JavaScript script and the Workflow tool's runtime executes it. The design follows the fan-out plus adversarial verification pattern from the Claude Cookbook fact-check example, which is launched from the Python Agent SDK.

| Stage | Agents | Job |
|---|---|---|
| Extract | One | Pull the factual claims out of the draft |
| Verify | One per claim, in parallel | Read the documents fresh in a clean context |
| Adversarial check | Skeptics | Challenge verdicts before acceptance |
| Report | One | Compile the go/no-go report returned as the result |

**Verdict contract.** A verifier answers `"confirmed"` and quotes the line that supports the claim, `"contradicted"` and quotes the conflicting line along with the correct figure, or `"unverifiable"` when no document addresses the claim. Exact quotation of the lines it used is mandatory.

**Enforcement in the script.** Scripts spawn subagents with `agent(prompt, options)`, and the `schema` option forces an agent to return structured output. Because verdicts arrive in a known shape, ordinary JavaScript between phases can select the confirmed ones and send only those to skeptics. That routing step spends zero tokens, since no agent performs it.

**Trade-off.** Running many subagents consumes substantially more tokens than one agent does. The runtime also runs at most 16 agents at once (fewer on machines with limited CPU cores) and queues the rest.